**Q: Say I've got an inventory lookup tool that's meant to be used from Claude's sandbox scripts rather than called on its own. How do I express that in the Claude API, and how would I check it's happening?**

Leave `"direct"` out of the tool's `allowed_callers` array and list only the code execution caller:

```json
"allowed_callers": ["code_execution_20260120"]
```

`"direct"` is the value that lets the model call a tool itself in a `tool_use` block. Omitting it guides Claude to call the tool only from within code execution.

To check, read the `caller` field on the response's `tool_use` block, which identifies which caller called the tool. Since your lookup tool is user-defined, it can't set `strict: true` while listing a code execution caller.